A good binder design run against PD-L1 is not a forecast of results on a user's own targets. The features that suit its IgV domain to a first attempt also make it easy for structure-based design: one rigid domain, plenty of public structures, a well-characterised functional face, and deposited complexes with the natural partner and with an engineered high-affinity partner. Those two complexes also supply positive controls. Both the recommendation and the caution come from the README of the Binder Gauntlet sample in the anthropics/life-sciences GitHub repository.